An engineer at a video game studio once registered the studio's own encryption key by clicking through the Claude Console. She now wants the same steps in code for the workspace behind the studio's dialogue-writing tool, and she needs to know which call matches which button.

On Claude Platform, the Admin API handles customer-managed encryption keys (CMEK) through an object called an external key. Creating an external key does what **Add key** does in the Console. Validating an external key does what **Verify** does.

In the Python SDK, **Add key** corresponds to `client.organization.external_keys.create`, and **Verify** corresponds to this call, which takes the external key ID returned at creation:

```python
client = anthropic.Anthropic()

validation = client.organization.external_keys.validate("ekey_<id>")

print(f"status: {validation.status}")
print(f"error: {validation.error}")
```